**Reference material for Claude Sonnet 5: behavior and safety**

Claude Sonnet 5 (model ID `claude-sonnet-5` on the Claude API) was released on June 30, 2026, and is now a legacy model. Anthropic publishes several references about it, and each answers a different kind of question.

The first concerns the Claude apps. When people chat with Claude Sonnet 5 on claude.ai or in the Claude apps, the model runs with a system prompt. Its text is public and appears in the Claude Platform release notes at https://platform.claude.com/docs/en/release-notes/system-prompts/claude-sonnet-5. A developer who wants to know which instructions Claude Sonnet 5 receives in those products can read them there.

The second concerns safety. The Claude Sonnet 5 system card records the safety evaluations for the model and the decisions made about deploying it. It is hosted on Anthropic's main site, at https://www.anthropic.com/claude-sonnet-5-system-card. The similar names are easy to confuse: the system prompt is text used by the model in the apps, while the system card is a report about the model.

The third concerns how long the model stays available. The "Model deprecations" page at https://platform.claude.com/docs/en/about-claude/model-deprecations gives the lifecycle status and retirement commitments of every Claude model, so it covers Claude Sonnet 5 along with the rest. Claude Sonnet 5 has the status Active (legacy), and its retirement will come no sooner than June 30, 2027. Claude Sonnet 5.6 is the current Sonnet model, and Anthropic suggests that developers consider migrating to it.